Replacing a connect token or your own certificate authority (CA) changes a Secret's name, so check `kubectl -n mcp-tunnel get secrets` before deleting the credentials of a Helm-installed Claude Enterprise MCP tunnel. Your own CA is in `tunnel-ca`, your own server certificate in `tunnel-tls`, the setup token in `tunnel-setup`, the connect token in `tunnel-connect`, and the CA and server certificate stored by setup in `mcp-tunnel`. Adjust this command until it names every Secret that you found:

```bash
kubectl -n mcp-tunnel delete secret mcp-tunnel tunnel-connect
```